Sending a file from disk to the Claude Files API in PHP takes three steps: import a helper class, open the file for reading, and hand the wrapped handle to the upload call.

```php
use Anthropic\Core\FileParam;

$file = $client->files->upload(
    file: FileParam::fromResource(fopen('upload_me.txt', 'r'), contentType: 'text/plain'),
);
```

Here `fopen('upload_me.txt', 'r')` opens the local text file and `contentType: 'text/plain'` declares its type. The code targets Anthropic PHP SDK 0.43.0 or later and sends no beta header. The wrapper that makes the handle uploadable is `FileParam::fromResource()`.